**Q: I keep guessing at names like a "foundry" gem or a "foundry" Composer package for Claude in Microsoft Foundry. What am I missing?**

You don't need a separate Foundry package in those languages. Ruby, PHP, and Python all install the general Anthropic SDK to work with Claude in Microsoft Foundry.

Ruby:

```bash
bundle add anthropic
```

PHP:

```bash
composer require "anthropic-ai/sdk" "guzzlehttp/guzzle:^7"
```

Python:

```bash
pip install -U "anthropic"
```

Note that the PHP command pulls in two packages, the SDK and Guzzle 7. Dedicated Foundry packages do exist for other languages, such as TypeScript, C#, and Go, which may be where the expectation came from.